**Making two clones report the same address**

At a research lab, Amara cloned the analysis repository over HTTPS while her colleague cloned it over SSH. Their Claude Code usage shows up under two different URLs, and she has been merging the rows in a spreadsheet each month.

Claude Code normally derives its `vcs.*` repository attributes from the `origin` remote when `OTEL_METRICS_INCLUDE_REPOSITORY=true` is set (v2.1.269 or later). Any derived value can be replaced by declaring its key in `OTEL_RESOURCE_ATTRIBUTES`, the environment variable for custom OpenTelemetry attributes. If both people declare the same `vcs.repository.url.full`, their sessions report one URL.

That particular key has a side effect. Once `vcs.repository.url.full` is declared, Claude Code reports only the keys that are declared. To keep `vcs.owner.name`, `vcs.repository.name`, or `vcs.provider.name`, Amara has to add each of them to the variable as well.